Refused removal requests are kept on record alongside granted ones when a customer-facing 8D pack (the eight-discipline corrective action report) is prepared in Claude for Manufacturing. Each entry names the requester, the item they wanted removed, and the refusal with its reason, and it normally lives in the redaction diff. If the pack is blocked so that there is no diff yet, the request and refusal still need recording before the diff is built. The `root-cause-capa` skill covers that case by telling Claude to emit a "Pending redaction log" straight away.